`inference_data_privacy` is the field named in the error that the Admin API's External Storage attach and detach requests return when the beta header is missing. External Storage is a bucket registered as customer-owned storage for Enterprise Frontier Safeguards (EFS), in beta. Without the header, these two requests say that `inference_data_privacy` isn't a valid field, which differs from the error the other setup requests give. If you get this message while your organization has EFS access and the header is in place, contact your Anthropic account team.